**The computer toolset has no built-in approval prompt**

The computer toolset in the Claude Python and TypeScript SDKs (beta) never asks a person for permission by itself. Its rule is mechanical: a call runs when your `confirm` callable approves it. When no `confirm` was passed, all calls run, and that includes each click. Tools also need no enabling step, since any computer tool implemented by your driver, the code that operates the desktop, is switched on by default.